**Q: I've always had Claude Code talk to Microsoft Foundry through my `az login`. That still works after my org turns on in-app sign-in, right?**

Not once Claude Code uses that in-app sign-in, which your admin sets up in the Enterprise Admin Console. From then on, your own cloud credentials stop signing model requests. For Microsoft Foundry, that covers credentials such as an `az login`, or a Microsoft Foundry key or a service principal in your shell. For Google Cloud, it covers credentials such as a `gcloud` login or a key file.

Your memory fits earlier Claude Code versions, which use those credentials to sign model requests. One exception remains: if the sign-in flow is `broker` and your admin hasn't allowed browser sign-in in place of the broker, your own credentials still sign them.